**Q: My batch worker serves two Claude Platform workspaces. I figured one federated token covers the whole organization, so I mint it once at startup. Right?**

That assumption is wrong. In Workload Identity Federation (WIF), the workspace is fixed at exchange time: when the Anthropic SDK trades your identity provider's JWT for an Anthropic access token, the token is scoped to the workspace that `ANTHROPIC_WORKSPACE_ID` names. Moving to another workspace takes a new token exchange.

Your worker therefore needs one exchange per workspace, each with that workspace's `wrkspc_...` ID. A rule enabled for more than one workspace, or for all, also makes the workspace ID required. The `ant` CLI is an exception in how you supply it: without a profile, it does not pass this variable into the exchange.